A quick first authorization and far fewer unexpected prompts to re-authenticate are the benefits Anthropic cites for its recommended auth approach on Model Context Protocol (MCP) servers that require OAuth. That approach handles client registration with Client ID Metadata Documents, abbreviated CIMD. In April 2026 Anthropic noted that the newest MCP spec included it and that Claude Code, Claude.ai and the MCP SDKs all supported it.